**Finding every Claude chat you've shared**

*I've been on Claude Pro for a while and have lost track of which conversations I made links for. Do I have to open each chat to check?*

There's no need, since Claude keeps a log of shared chats for users on the Free, Pro, Max, and Ultra plans. Go to Settings > Privacy (https://claude.ai/settings/data-privacy-controls), look for the **Privacy settings** section, and click "Manage" beside **Shared chats**. That opens a **Shared chats** modal where you can review and access what you've previously shared in one place, and where each listed chat has an "Unshare" option.